Code that assumes a turn's `result` message always precedes its `idle` state report, or always follows it, is unsafe in the Claude Agent SDK for TypeScript, because both orders can occur. The `idle` report is a `session_state_changed` message, received when `CLAUDE_CODE_EMIT_SESSION_STATE_EVENTS=1` is set. A separate question is whether `idle` should hold off while a background subagent or a workflow run is still going. The setting that changes this behavior is `CLAUDE_CODE_BG_TASKS_REPORT_RUNNING`.